Loading Claude Code Analytics API records into a reporting database calls for a timestamp column and an identifier column. The day arrives as a full RFC 3339 timestamp in UTC, such as `2025-09-08T00:00:00Z`, so a parser that expects only `2025-09-08` needs adjusting. The organization arrives as a UUID, such as `dc9f6c26-b22c-4831-8d01-0446bada88f1`. The record fields that hold these two values are `date` for the timestamp and `organization_id` for the UUID.